A language tutor uploads a photo of herself and asks for a talking-head clip made straight from that picture, with nothing changed. Will Claude stop to show her an image first? The QuickDesign skill (anthropics/claude-plugins-community) has two confirmation gates: Gate 1, a plan summary before any generation, and Gate 2, approval of a banana edit (a Nano Banana image edit) before Seedance R2V makes the video. When a talking-head UGC segment uses the original source reference with no edit, Gate 2 does not apply. Nothing new has been rendered to approve, because the source is what she supplied. Only Gate 1 applies.

The skill adds a caution, though: going without a banana edit is a real choice, so Claude surfaces it in the plan summary instead of silently assuming it.